Typed Go values are easier to pass to a function than raw JSON, so a tool's arguments get decoded first. For an `anthropic.ToolUseBlock` in the Anthropic Go SDK, `variant.JSON.Input.Raw()` gives the raw input, which is converted to bytes for `json.Unmarshal`. Once the function has run, its output goes back as a string tied to the tool use block's ID, built by `anthropic.NewToolResultBlock`.

```go
// variant is the anthropic.ToolUseBlock from block.AsAny()
err := json.Unmarshal([]byte(variant.JSON.Input.Raw()), &input)
if err != nil {
	panic(err)
}
b, err := json.Marshal(GetCoordinates(input.Location))
if err != nil {
	panic(err)
}
result := anthropic.NewToolResultBlock(block.ID, string(b), false)
```